Over two years, a coding assistant's request builder picked up a date stamp in the system prompt, a rewritten opening message and a reminder that gets stripped a turn later. Now on Claude Fable 5.1 via the Claude API, it loses earlier reasoning, and the developer has filed one ticket per broad category of failure.

Categories are too coarse here. Preserved thinking invalidates `thinking` blocks when anything sent before them changes, and in a harness that grew over time several edits usually hit the same request. In that case the unit of work is the attribution line rather than the break pattern. An attribution line is one line printed by `prefix_diff.py` for the pair of requests where a conversation first breaks, and it stands for one edit with one site in the code. Rank those lines and fix each in its own diff.